In a C# backend for a car-rental pricing assistant, the request builder still attaches a manual reasoning allowance. The team wants Claude to pick its own depth and needs to know which field to edit first.

The first step in moving from extended thinking (a developer-set budget) to adaptive thinking (Claude determines when and how much to think) is the `thinking` field, named `Thinking` in C# and Go. It is set to `{type: "adaptive"}` and carries no `budget_tokens`, which C# and Go call `BudgetTokens`.

On models where thinking is always on or on by default, the field can be omitted instead. Claude 5 and later models and Claude Mythos Preview have thinking on when the parameter is left out. On other models, such as Claude Opus 4.6 or Claude Opus 4.8, omitting it leaves thinking off, so the team must set it explicitly there.